Olu's company built a central service last year that all internal AI tools call. It accepts requests in the Anthropic Messages API format and passes them on to AWS. Now Olu is deploying the desktop app and has started filling in Amazon Bedrock credentials for it.

He can stop there. An organization that already operates an LLM gateway speaking the Anthropic Messages API should configure Claude Desktop on 3P with the gateway provider instead of Amazon Bedrock. The gateway holds the AWS credentials, and the app authenticates only to the gateway. Devices need no prerequisite for this approach. Per-user identity is handled at the gateway, so Olu relies on it to tell users apart.